**Adjusting Claude's behavior for a single Slack channel**

Suppose Claude should act differently in your project channel than it does elsewhere in Slack. Find any message Claude has sent in that channel and look at its footer. The link there, labeled **Configure**, takes you to the per-channel settings screen of Claude Tag, known as the Configure page. It holds controls such as standing instructions for the channel and whether Claude answers without being mentioned.